**Questions and answers: automatic tool-call decisions and the ant CLI in Claude Managed Agents**

*What did Anthropic announce for Claude Managed Agents on September 10, 2026?*
A changelog entry for API accounts said that permission policies had gained an automatic option, the auto permission policy, which lets agents run routine tool calls automatically.

*Does auto mean that every tool call runs?*
No. The server evaluates each call, from agent tools and MCP tools alike, and running it is one of three possible results. The server can also deny the call, or it can pause for the user's approval when it can't decide.

*How can a developer tell how a particular call was handled?*
Tool use events carry that information. When the auto permission policy is in effect, those events report how each call was evaluated.

*Where can a person approve a paused call?*
One place is the terminal. The ant CLI, in version 1.32.0, added `ant beta:sessions connect`. The command follows a Claude Managed Agents session live and lets the user allow or deny waiting tool calls. It also lets the user send messages to the session.

*What does the `--web` flag do?*
Running `ant beta:sessions connect --web` opens the Console's session viewer. The viewer is served locally.